A podcast network's agent announces new episodes in Slack. Its developer has the short-lived token in place, but the renewal details (the app's ID, its secret, the long-lived token and the granted permissions) are still scattered across a config file.

Those values have a designated place in Claude Managed Agents. A vault stores MCP server credentials, and a credential of type `mcp_oauth` includes a nested `refresh` hash:

```ruby
refresh = {
  token_endpoint: "https://slack.com/api/oauth.v2.access",
  client_id: "1234567890.0987654321",
  scope: "channels:read chat:write",
  refresh_token: "xoxe-1-...",
  token_endpoint_auth: {
    type: "client_secret_post",
    client_secret: "abc123..."
  }
}
```

`token_endpoint` is the provider's token URL, `client_id` identifies the app, and `scope` lists the permissions in one string. The secret is not a top-level key: `client_secret` nests inside `token_endpoint_auth`, next to `type: "client_secret_post"`. In the Ruby SDK this hash is the `refresh:` entry of the `auth:` argument to the beta call `client.beta.vaults.credentials.create`.